An application might first cache a prompt prefix with the default 5-minute lifetime and send a follow-up three minutes later that requests a 1-hour lifetime. If the follow-up reads the existing entry, the timer that starts over is the 5-minute one. In Claude prompt caching, reading a 5-minute entry restarts its 5-minute lifetime regardless of whether the new request's `cache_control` includes `"ttl": "1h"`.